The 400 text that the Claude Messages API returns in preserved-thinking `error` mode (`prefix_mismatch_behavior` set to `"error"`, beta header `thinking-binding-controls-2026-08-01`) doubles as a diagnosis for code that never sees response headers. After reporting the invalid thinking block, it usually closes with one sentence naming the first changed path:

```text
Content that preceded this block when it was created is missing from this request, starting at `messages.2`.
```

The wording of that closing sentence depends on the kind of edit, and sometimes the sentence is absent.